**`stop_reason: "compaction"` and the SDK thread helper**

`stop_reason: "compaction"` comes from compaction at a token threshold, where the API summarizes a conversation. Message threads (beta) accept one form of the `compact_20260112` edit on the Claude API, Claude Platform on AWS and Claude in Microsoft Foundry. After this stop reason, the SDK thread helper's next turn receives a 404 error. The helper then replays the full conversation, `compaction` block included, in a new create request, or it stops using `thread`. A replay has messages ahead of the block, so the API might not store it. If so, the helper replays every turn or stops using `thread`.